**Position of a repeated `role: "system"` message**

A `role: "system"` message brings back an instruction or per-message effort level that was summarized away by on-demand compaction (Claude API beta, header `compact-2026-09-04`). In the basic loop, `messages` is then ordered like this:

1. the `compaction` block, which holds the summary
2. the next new `user` turn
3. the `role: "system"` message that states the instruction or effort level again

The system message is not a one-time addition. It stays in the history on every request from then on.